**Picsart Media Studio: An Overview**

Picsart Media Studio is a plugin in the Claude marketplace on claude.com. Its listing carries the tagline "Turn your clips and photos into finished videos," and it describes a tool for creating, editing and rendering videos and images in Claude.

The central idea of the plugin is the editable scene. A user describes what they want in plain language, and Picsart Media Studio turns that request into a scene. The material for a scene can come from several places:

- the user's own clips and photos
- files in the user's Picsart Drive
- text
- the plugin's built-in templates, looks and transitions

According to the listing, "Every result is an editable scene you can refine and render again." A first render therefore does not have to be the final one, since the same scene can be adjusted and rendered a second time. Results can also be saved to the user's Picsart Drive, which makes Drive both a place that material comes from and a place where work can be kept.

The listing names six uses for the plugin, each illustrated with an example prompt:

1. Start from a Template
2. Use Your Own Media
3. Edit and Assemble Videos
4. Add Captions
5. Reframe Videos
6. Preview and Export

The first two concern where a scene begins, the next three concern changes made to video, and the last concerns checking the work and producing files from it.